**An instruction takes over from a forced tool call**

Imagine an extraction step that always made Claude Opus 5 call one tool. Claude Fable 5.2 can't be forced this way, so the step needs a redesign. One option is to tell the model explicitly to use the tool, declare it with `strict: true`, and let the choice be `auto`. The other is JSON outputs. Where encryption keys are customer-managed, Claude Fable 5.2 offers neither JSON outputs nor strict tool use, leaving `auto`, the instruction and your own validation of the tool input. The settings being retired are `tool_choice` `any` and `tool`.